A Claude Office add-in deployment that never sets `entra_sso=1` can skip Azure admin consent. The flag is set when the add-in needs the user's Entra token: on AWS Bedrock, which takes it as the STS web identity, and for per-user configuration by way of extension attributes or a bootstrap endpoint. In those cases the admin goes through the consent procedure in `commands/consent.md`, which the `claude-for-msft-365-install` setup wizard runs as its Step 2.